**`model.effort` in `anthropic_beta_bedrock_agent`**

`model.effort` is a read-only attribute of the `anthropic_beta_bedrock_agent` data source, which reads a Managed Agents agent on Amazon Bedrock in the Anthropic Terraform provider (public beta). It records how hard Claude works on each inference call. The value is a nested object rather than a plain string, with five attributes that the provider's documentation lists without any inner fields:

```
model.effort.low
model.effort.medium
model.effort.high
model.effort.xhigh
model.effort.max
```

The attribute is always present; when no effort was supplied, it is resolved to the per-model default at save time.